Customers of a no-code chatbot builder choose a model from a menu, and the developer fills that menu from a list of names collected from old projects. She wants it limited to models that work with long-lived agent conversations.

For session operations in Claude Managed Agents (beta, header `managed-agents-2026-04-01`), these are the supported models:

- Fable: `claude-fable-5-2`, `claude-fable-5-1`, `claude-fable-5`
- Mythos: `claude-mythos-5-2`, `claude-mythos-5-1`, `claude-mythos-5`, `claude-mythos-preview`
- Opus: `claude-opus-5-6`, `claude-opus-5-5`, `claude-opus-5`, `claude-opus-4-8`, `claude-opus-4-7`, `claude-opus-4-6`, `claude-opus-4-5-20251101`
- Sonnet: `claude-sonnet-5-6`, `claude-sonnet-5-5`, `claude-sonnet-5`, `claude-sonnet-4-6`
- Haiku: `claude-haiku-5-5`, `claude-haiku-4-5-20251001`

Two of the twenty identifiers carry a date suffix and should be copied in full. The menu belongs before the conversation starts, because `model` can't change after a session is created. A choice that differs from the agent's model goes in as an override at creation.